A language school sells the same conversation practice app in French, German and Italian editions, each with its own bundle ID, and wants them all to reach Claude with no key and no server. One app integration in the Claude Console registers them for App Attest, the device verification mode of Claude for Foundation Models (Swift, beta, OS 27 betas).

A person with the admin role in the school's Console organization opens `platform.claude.com/keys/app-integrations` and clicks **Create app integration**. The form takes a name, the workspace to bill, the Apple Developer Team ID, and one or more bundle IDs up to a maximum of 32, so three editions fit easily.

The workspace deserves care before submitting. An integration belongs to a single workspace, and that choice can't be changed later. App Attest also doesn't work in a workspace where Anthropic Human Review is turned off.